"Control plane," in Claude Managed Agents, covers creating and updating agents and environments. The recommended owner of that work is Anthropic's `ant` CLI, which syncs version-controlled definition files through `ant apply`. Its counterpart, the "data plane," covers running sessions with the stored agent ID, and that part belongs to the application's own code. In a PHP project, data-plane work means calls such as `$client->beta->sessions->create`, given an agent ID that was saved earlier.